When in-house counsel wants a status request drafted for just one matter, there is no need to wait for the weekly run. Passing the matter's slug, as in `/oc-status --slug=foo`, produces a draft for that matter alone, while plain `/oc-status` works whenever it is typed. Both are ad hoc uses of the outside counsel status skill in litigation-legal, a plugin published in Anthropic's claude-for-legal GitHub repository.